A market researcher at a small consultancy wants to type a question into a web page, watch the answer being written, and later check which searches produced it. The Chat SDK × Claude Managed Agents quickstart does this. It lives at `managed-agents/chat-sdk` in the anthropics/claude-quickstarts GitHub repository and puts a research analyst in a browser chat window.

The work is split in two. Vercel's Chat SDK owns the chat surface. Claude Managed Agents, the agents that Anthropic runs with server-side sessions, owns the research, with one persistent session per conversation. The reply streams token by token while a live feed shows the tool calls the analyst makes. Once a turn ends, its tool calls stay in the transcript as a collapsible trace, so the researcher can open an earlier turn and see the steps behind it.